Language choice decides two things for a Claude agent with tools: whether the loop is automated, and whether MCP server tools can be plugged in without a hand-written bridge. A team on C#, PHP, Ruby, Go, Java, TypeScript or Python gets both, because those SDKs include the tool runner (beta) and turn an MCP server's tools into runner tools. A team on Rust takes the other route, the manual agentic loop, where its own code calls the Claude API, executes each requested tool and sends the results back.